Free fields are the request parameters that may vary from turn to turn within a Claude API message thread (beta). The group includes `max_tokens`, `stop_sequences`, `stream`, `metadata` and `service_tier`, plus other fields for which message threads name no rule. They contrast with create-only fields (`system`, `tools`), sent once, and fixed fields such as `model`, which must match on every request.